Internal and external links are held to different expectations when Claude reviews changed files for the Claude Cookbooks. An internal link should use a relative path, while an external link should point to a stable, reputable source. Links in general should use HTTPS, with the qualifier "where possible." Together these three points form the Best Practices item of the link-review command, defined in `.claude/commands/link-review.md` in the anthropics/claude-cookbooks GitHub repository.